**Q: I assumed the thinking budget and `max_tokens` were unrelated settings, so I set both to 1024 for Claude on Vertex AI. Is that fine?**

That combination isn't valid, because the two settings are linked. When extended thinking is enabled, your `max_tokens` parameter must exceed the thinking budget (`budget_tokens`, the maximum number of tokens Claude can use for reasoning). Equal values don't satisfy the rule. With a thinking budget of 1024, `max_tokens` must be at least 1025. Lowering the budget isn't an option in your case, since 1024 is already the minimum allowed, so raise `max_tokens` instead. The value 1025 is only the floor, and in practice you'll want a much larger buffer, such as a `max_tokens` of 4000.